**Keeping a trail from a response to a customer**

Hundreds of online stores share a product-description generator built on Claude. The operations lead asks how the team would work out which store was behind a particular response if a record about it came up later. Today the service discards everything except the generated text.

A small log answers this for a platform that offers Enterprise Frontier Safeguards (EFS) on Claude Platform. Whenever a response carries a message ID of the form `msg_...`, the platform records that ID next to the customer's user profile ID, the value it sent in the `anthropic-user-profile-id` header. Each log entry needs those two values: the message ID and the user profile ID.

The pairing can help the team trace Safety Cases and Access Transparency records back to a specific store. It is written for each response with a `msg_...` ID, so the logging belongs in the code path that handles every customer response.